**Help, I searched for a Cowork task from before my account switched over and got nothing. Was it deleted?**

An empty search result doesn't mean the task is gone. In the new Claude experience that merges Claude Cowork and chat, existing Cowork tasks carry over, but search doesn't include the older ones. Search covers your chats and new conversations.

To locate an older task, look for it by name in Recents, the list where chats and Cowork tasks live together. If you have the new look, you can find older tasks in Library. This search gap is a current limitation of the merged experience, which is rolling out on Pro, Max, and Ultra plans and is available on Team and Enterprise plans where Chat and Cowork unified is turned on.